**The wrong spreadsheet keeps tagging along**

Estimators at a building firm keep several near-identical quotes open on their Macs and sometimes hand Claude whichever one is showing in another window. Their manager, Declan, would rather they pick files deliberately. Many of the Macs have already granted Claude the Accessibility permission.

The firm's third-party (3P) deployment of Claude Desktop has a boolean key for this, `quickEntryFileSharingEnabled`, available since 3.6556.1. It lets macOS users attach the file open in another app's window in Quick Entry.

```json
{ "quickEntryFileSharingEnabled": false }
```

Off applies even where the Accessibility permission is already granted, and the feature never asks for that access. Another app's window that a user mentions with @ in a chat then comes without its file too. Files that users attach themselves are not covered, so the estimators can still add a chosen quote. Claude's other uses of the Accessibility permission are also outside this key.